`allowed_ips`, at the path `gateway.config.upstream.allowed_ips`, belongs to upstream IP validation in the MCP tunnel Helm chart (Claude Platform, research preview). It matters on managed Kubernetes distributions that allocate the Service CIDR, the address range for Services, outside the standard private ranges. On such a cluster, add the setting to `values.yaml` if your tunnel routes target in-cluster Services.